**Can Claude's sandbox code call my MCP connector tools?**

*I assumed every tool in a Claude API request could be called from Claude's code. I have an MCP connector plus the browser use toolset. Can I enable both for programmatic tool calling?*

No, neither qualifies. Programmatic tool calling, where Claude writes code that calls your tools inside a code execution container (tool version `code_execution_20260120` or later), excludes tools supplied by an MCP connector.

The computer use and browser use toolsets, `computer_toolset_20260801` and `browser_toolset_20260801`, are excluded too. A tool's `allowed_callers` field says who may invoke it, and on these two toolsets the only accepted value is `"direct"`, so a code execution tool version can't be listed there.